Request bodies, streaming, responses and model IDs such as `claude-sonnet-5-6` match the Claude API's on one of the two Claude offerings on Google Cloud. On that offering, Claude API behavior is assumed wherever no platform difference is documented, Vertex AI's feature restrictions are irrelevant, and `AnthropicVertex` is the wrong client. It is called Claude Models on Google Cloud (Anthropic managed), and its beta Python client is `AnthropicGoogleCloud`.

```python
from anthropic import AnthropicGoogleCloud

client = AnthropicGoogleCloud(project="<project-id>", workspace_id="wrkspc_...")
```